Summarizing a long report is often only the first of several requests about it. With `claude-opus-5-6` on the Claude API, a TypeScript program can keep the report in `system`, keep the short instruction in a user message, and make the repeated text cheaper on later calls. The piece that does this is the top-level `cache_control: { type: "ephemeral" }`, known as automatic prompt caching.

```typescript
import Anthropic from "@anthropic-ai/sdk";

const client = new Anthropic();

const response = await client.messages.create({
  model: "claude-opus-5-6",
  max_tokens: 16000,
  cache_control: { type: "ephemeral" },
  system: largeDocumentText,
  messages: [{ role: "user", content: "Summarize the key points" }],
});
```